**Q: My backend has to answer custom tool calls from a Claude Managed Agents session. Could the service just shell out to `ant beta:sessions:events stream` and parse the lines?**

Build that with the SDK. A shell loop around the `ant` CLI (open the event stream, send a message, read lines until the session goes idle) suits interactive exploration and demos. Application code belongs on the SDK when it has any of these needs:

- reacting to `agent.tool_use` or `agent.custom_tool_use` events, which is your case
- reconnecting after the stream drops
- deduplicating streamed events against what `events.list` returns

Both tools call the same API, so you give up nothing by switching. Drive Managed Agents (beta) sessions from your code with `sessions.create()`, `events.stream()` and `events.send()`, and keep `ant` for inspecting things from a terminal.